Can a new allow rule override an old block? A developer at a solar installation company hoped so. Claude couldn't reach an inverter maker's site, so she scripted a rule to permit it, and the request came back as `400` with `credential_host_restricted`.

The Claude Tag API refuses to allow a host in a domain entry (a Bundle's rule that allows or blocks hosts) when the organization blocks that host with an entry that the API can't change. Examples are a read-only entry and an entry in one of the Bundles that the API can't change.

She can drop the host from the request, or change the block entry in claude.ai. If the block entry isn't listed there, she asks her Anthropic account team. The API is in beta, serves Claude Enterprise organizations only, and takes the header `anthropic-beta: experimental-claude-tag-2026-10-21`.